Two sources are involved in auditing Agent Skills activity on Claude Models on Google Cloud (Anthropic managed). For Claude Console actions, enable the Compliance API and read its Activity Feed, since Google Cloud's logs may not capture them. For requests sent to the Skills API, enable the Cloud Audit Logs type called Data Access logs.